# Questions and answers: the environment behind the Claude Cookbook RAG guide

**Which Python version did the recorded run use?**
The setup of "Retrieval augmented generation", a Claude Cookbook guide published July 2, 2024, was recorded in a Python 3.11 environment. The guide builds and optimizes a RAG system, in which retrieved documents help Claude answer questions specific to a knowledge base.

**Which versions of the data and plotting libraries were present?**

| Library | Version in the recorded run |
|---|---|
| pandas | 2.0.3 |
| numpy | 1.24.4 |
| matplotlib | 3.7.2 |
| seaborn | 0.12.2 |
| scikit-learn | 1.5.1 |

These five cover data manipulation and visualization. The numbers describe what was installed at the time of recording, since install lines such as `%pip install pandas` specify no version.

**How many API keys are needed?**
Two are needed, because two services are involved. Anthropic issues the key for interacting with Claude through the `anthropic` package, and Voyage AI issues the key for the `voyageai` package.

**Where does the embeddings key go?**
The Voyage AI key, which is used to generate embeddings, is held in the environment variable `VOYAGE_API_KEY`. Its Anthropic counterpart is `ANTHROPIC_API_KEY`. The notebook assigns both through `os.environ`, with placeholder strings standing in for the actual secrets:

```python
import os

os.environ["ANTHROPIC_API_KEY"] = "ANTHROPIC KEY HERE"
os.environ["VOYAGE_API_KEY"] = "VOYAGE KEY HERE"
```

**Will a new run reproduce the published metrics?**
Different absolute values are to be expected on current models. The recorded results, such as end-to-end accuracy rising from 71% to 81%, came from Claude 3 Haiku for generation and Claude 3.5 Sonnet as the judge.